**Switching between staging and EFS profiles in the CLI**

*I bounce between two workspaces all day with CLI sign-in, and honestly I lose track. Only one has Enterprise Frontier Safeguards (EFS) on. How do I keep my Messages API calls in the right one?*

Sign in under a CLI profile for the EFS workspace, then activate that profile and confirm it each time you switch back:

```
ant profile activate <profile>
ant auth status
```

The first command activates the profile, and the second confirms it. Run both, because a Messages API request goes through whichever workspace its credential acts on. If the other profile is still active, the request can succeed without EFS, and you could take that success as a sign that EFS applied.